**I'm designing a handler for Claude's user profile webhook events. Can I assume every "opened" event is eventually paired with a "resolved" one, even if we delete the profile?**

Don't assume that. Deleting a user profile ends its open enforcement actions (restrictions or bans) without a `user_profile.enforcement_action_resolved` event. The triggers are defined as follows:

- `user_profile.enforcement_action_opened`: Anthropic opens an enforcement action on a user profile.
- `user_profile.enforcement_action_resolved`: an action ends, either because Anthropic resolves it or because its `expires_at` time passes.

If your handler tracks open actions, it needs to account for deletion separately from the resolved event. These event types belong to organization webhooks, a Claude API beta (header `webhooks-2026-10-07`). Their delivery isn't live, so Anthropic doesn't send them, although you can register endpoints and build the handler.